The TravExp plugin for Claude, a travel itinerary plugin in the Claude marketplace, gives a user two ways to begin. One is to start fresh with a new trip plan. The other is to take any itinerary that Claude has generated and transform it into a TravExp experience, a step that the listing describes as instant. After either start, the listing says, the user can continue refining the trip on TravExp with one click.